**An executor that handles one step at a time**

A developer drives a lab instrument's control software through a remote relay that carries a single command per exchange. Claude sometimes replies with a click, some typing and a keypress together, and his loop has been running the first and dropping the rest.

Several actions in one turn is normal for the computer use toolset (`computer_toolset_20260801`) on the Claude API. Each action is a call to a member tool such as `left_click` or `type`, and a group of them is called a batch action. For an agent loop that can run only one action per round trip, the request should turn batching off. He sets `disable_parallel_tool_use` to `true` inside the request's `tool_choice`. The setting belongs there, not on the toolset entry in `tools`. Claude then returns at most one member `tool_use` block in each turn, which matches what the relay can carry.